**How do I check and change the hours on one particular queue through the Zoom Contact Center API?**

Use the queue's operating hours path, `/contact_center/queues/{queueId}/operating_hours`, replacing `{queueId}` with the ID of the queue. A GET request reads the queue's operating hours, and its operation ID is `getAQueueOperatingHours`. A PATCH request updates them, under the operation ID `QueueOperatingHoursUpdate`, which begins with a capital Q.

```
GET   /contact_center/queues/{queueId}/operating_hours
PATCH /contact_center/queues/{queueId}/operating_hours
```

The Contact Center reference in the partner-built Zoom plugin for Claude lists both operations under its Queues tag, with the base URL `https://api.zoom.us/v2`.